**What does the API call look like for generating a full HTML page with Claude in Python? I'd like to see text as it arrives.**

Use streaming in the Anthropic Python SDK, as the Claude Cookbook's frontend aesthetics notebook does. It creates the client from the `ANTHROPIC_API_KEY` environment variable, opens a stream with model `claude-sonnet-5-5` and `max_tokens=64000`, and collects the text piece by piece:

```python
import os
from anthropic import Anthropic

client = Anthropic(api_key=os.environ.get("ANTHROPIC_API_KEY"))

full_response = ""
with client.messages.stream(
    model="claude-sonnet-5-5",
    max_tokens=64000,
    system=system_prompt,
    messages=[{"role": "user", "content": user_prompt}],
) as stream:
    for text in stream.text_stream:
        full_response += text
```

Your design instructions go in `system_prompt` and the page request goes in `user_prompt`. Inside the loop you can display `full_response` as it grows, which is how the notebook shows live progress.